**I'm designing an inventory assistant on the Claude API that makes several lookups per question. Which features let it work through each result and still remember its logic when the user follows up?**

Combine thinking with tool use. Thinking lets Claude reason through a problem, and tool use lets it call your lookups. Together they give you an agent that reasons between tool calls and carries its reasoning from one turn into the next. Your application sends the thinking blocks, which hold that reasoning, back to the API, and which earlier blocks stay in the context varies by model.

Retained thinking is billed as input tokens. Prompt caching bills earlier turns, thinking included, at the cache read rate; keep the thinking settings unchanged so that the cache keeps matching. A task budget tells Claude how many tokens the agent loop has, as a target and not a cap.